`account-research` is a skill in the Common Room plugin for Claude that handles four patterns: full overviews, targeted field questions, honest responses when data is sparse, and data from Common Room's MCP server combined with LLM reasoning. It includes web search for recent news and scopes automatically to "My Segments," the user's territory in Common Room. Companies not yet in Common Room are found in Prospector, and the skill maps the buying committee, offering candidates for the gaps.